# How to get a single-letter answer from `claude-opus-5-6`

`claude-opus-5-6` rejects a prefill (a final `assistant` message written by the developer), so a Claude Messages API request for a multiple-choice answer relies on a system prompt and a check in code. The steps use the Python SDK.

**1. Send only a `user` message.** The system prompt tells Claude to reason in its thinking and reply with the letter alone.

```python
message = anthropic.Anthropic().messages.create(
    model="claude-opus-5-6",
    max_tokens=1024,
    system="Answer with only the letter of the correct option. Work it out in your thinking first. The reply is plain text with no Markdown and holds nothing but the answer.",
    messages=[
        {
            "role": "user",
            "content": "What is Latin for ant? (A) Apoidea, (B) Rhopalocera, (C) Formicidae",
        }
    ],
)
answer = next(
    (block.text.strip() for block in message.content if block.type == "text"), None
)
if answer not in ("A", "B", "C"):
    raise ValueError(f"Unexpected answer: {answer}")
print(answer)
```

**2. Leave room for thinking.** Thinking tokens count toward `max_tokens`, so the limit is `1024` and not `1`. Thinking is on by default for `claude-opus-5-6`. A Claude 4.6 or later model that has it off by default needs `thinking: {"type": "adaptive"}` in the request.

**3. Select the text block by `type`.** The response from `claude-opus-5-6` may open with a `thinking` block, or it may skip thinking on a question this simple and hold only `text`. Trim the whitespace, then confirm that the result is `A`, `B`, or `C`.

**4. Handle a failed check by `stop_reason`.** With `max_tokens`, the `text` block might be missing, so raise the limit and resend. With `refusal`, Claude declined, and a retry on another model is possible. For anything else, resend or report the failure.